The DocuSeal plugin in the Claude marketplace can send a document to multiple signers, and it does so via email. It also searches submissions, covering both those that are signed and those that are still pending. Three search criteria appear in its listing: the submitter's name, the submitter's email and the template.